**Q: Fable 5.1 token limits? And are they the same on Mythos 5.1?**

A: Claude Fable 5.1 has a 1M token context window by default and 128K max output tokens. Claude Mythos 5.1, which shipped alongside it for Project Glasswing participants, has the same two limits.

The numbers measure different things. The context window is the amount of text, counted in tokens, that the model can work with at once, and Anthropic's changelog gives 1M as the default size on both models. Max output tokens is the ceiling on how much the model can generate in a response. A 1M token window therefore does not mean a 1M token reply, because output on Fable 5.1 and Mythos 5.1 stops at 128K tokens.